**Checklist please: what must a request contain for a Claude task budget to be accepted?**

Task budgets are in beta, and a valid request meets four conditions:

1. It goes through the Messages API.
2. It targets a supported model, such as Claude Opus 5.6.
3. It sends the beta header `task-budgets-2026-03-13`.
4. Its `task_budget.total` is 20,000 tokens or more. Anything smaller returns a 400 error on every supported model.

The total is named `taskBudget.total` in Java and PHP and `TaskBudget.Total` in C# and Go. This Python SDK request uses the lowest accepted value:

```python
client = anthropic.Anthropic()

with client.beta.messages.stream(
    model="claude-opus-5-6",
    max_tokens=128000,
    output_config={"task_budget": {"type": "tokens", "total": 20000}},
    messages=[{"role": "user", "content": "Summarize this module."}],
    betas=["task-budgets-2026-03-13"],
) as stream:
    response = stream.get_final_message()
```